**Q: My PDFs are reports full of charts and photos. A colleague told me Claude ignores the images when citations are on, and someone else said it can cite a figure. Who's right?**

Neither is quite right. When you send a PDF to the Claude API as a document block with `"citations": {"enabled": True}`, the images in the file are processed, so they aren't ignored. Only the PDF's text content can be cited at this time, though. A citation is the structured reference that ties a claim to a passage and its page numbers, and for PDFs those passages are sentences of text. For your reports, expect citations that point to written paragraphs, and don't build an interface that waits for a citation pointing at the image of a chart or photo.